A Bundle's target list can look normal while the Claude Tag API keeps refusing edits to that Bundle's instructions, repositories, plugins, domain entries, and credentials, allowing only credential deletion. A target records one Bundle attached to one Slack channel or workspace, and some attachments have none. In this beta API for Claude Enterprise organizations, a likely cause is an unsupported attachment, such as one to an Enterprise Grid as a whole or to a project, most of which produce no target to list.